**Getting a 400 when I create a Managed Agents cloud environment with `packages` and `limited` networking. What am I missing?**

Check `allow_package_managers`. In the Claude Managed Agents beta, a cloud environment that both lists `packages` and uses `limited` networking must set that flag to `true` inside `networking`, or the API refuses the request with a 400 error. The flag defaults to `false`, and putting the registry hosts in `allowed_hosts` does not replace it. A working Python SDK call looks like this:

```python
environment = client.beta.environments.create(
    name="data-analysis",
    config={
        "type": "cloud",
        "packages": {"pip": ["pandas"]},
        "networking": {"type": "limited", "allow_package_managers": True},
    },
)
```